**Q: I keep downloading files from Drive and re-uploading them to Claude. Is there a smarter way, and where do I set it up?**

Connect the app. In the unified Claude experience, where chat and Claude Cowork share a conversation, connected apps such as Google Drive, Gmail, Microsoft 365, or Slack are available during a task, so Claude can look up the files and messages it needs. Add them in **Customize > Connectors** (claude.ai/customize/connectors), or in **Plugins** or **Explore** if your sidebar shows one of those instead.

With Google Drive connected, you can ask "Find last quarter's board deck in my Drive and summarize its main points." Unified Claude is on Pro, Max, and Ultra plans, and on Team and Enterprise plans where **Chat and Cowork unified** is turned on.